**Q: Two parameters in my MCP tool both want a region header. Can I name one `Region` and the other `REGION` to keep them apart?**

Changing the case does not make them distinct. In MCP SEP-2243 (created 2026-02-04), `x-mcp-header` marks a tool parameter whose value is sent over Streamable HTTP as an `Mcp-Param-{Name}` header, and those names must be unique case-insensitively. A client MUST reject the tool definition if two properties both use `"x-mcp-header": "Region"`, and it MUST also reject one that pairs `"x-mcp-header": "Region"` with `"x-mcp-header": "REGION"`. Give each property a name that differs in more than capitalization. SEP-2243 has Final status and describes the accepted design, while the current specification holds the authoritative rules.